**Protecting a public collector that receives Cowork events**

Events from Cowork sessions running in the cloud originate on Anthropic's servers, so a collector that cannot be reached from the public internet will not receive them. Opening the OpenTelemetry collector to the internet means it should demand authentication, with a credential limited to sending events. For Team and Enterprise organizations using Cowork monitoring, that credential is supplied as a header, for example `Authorization=Bearer your-token`, under **Organization settings > Data and privacy** in **OTLP headers**.